**New to Claude Tag here. My Bundle has a credential for a service. Do I also need an allow entry for that domain, just to be safe?**

No, leave it out. In an Anthropic-hosted environment, a matching Bundle credential is enough for Agent Proxy to let a request through, provided no block entry decides it. Adding an allow entry for the same requests brings a risk. When a request matches both, the credential is usually attached, but certain channels, such as ones with channel-only access, can send the request with no credential. Skip allow entries for traffic that a credential already matches. The Claude Tag API, where you add domain entries, is in beta and open only to Claude Enterprise organizations.